To gauge Claude Code's impact on development workflows from OpenTelemetry data, look at commits and pull requests, which are exported as `claude_code.commit.count` and `claude_code.pull_request.count`. To gauge productivity instead, look at how much code was added and removed, a figure that Claude Code lets you split per model. The metric tracking those additions and removals is `claude_code.lines_of_code.count`.